**When an MCP server replies with a question instead of a result**

Sometimes a Model Context Protocol (MCP) client sends a request with its parameters and the server's response asks for more information rather than delivering the outcome. The client's job is then to collect what was asked for, whether from the user or from another source, and send the original request again with those answers added. Once the server has sufficient information, its response is the final result. In the 2026-07-28 specification, this four-step sequence of request, ask, retry and result is the Multi Round-Trip Requests (MRTR) flow.